**`error.details.error_code` on the Download File endpoint**

`error.details.error_code` is the field in the response body that holds the specific error code when the Claude API's Download File endpoint (`GET /v1/files/{file_id}/content`) rejects a request. Values such as `file_not_downloadable` (HTTP status 400) and `file_expired` (HTTP status 404) appear there. These codes are not the only possible failures: Download File, like every method, can also return the general HTTP errors.